# Effort steps that depend on measurement

Effort is the Claude Messages API setting, sent as `output_config.effort`, that decides how many tokens a model spends on a response. Its levels are `low`, `medium`, `high`, `xhigh` and `max`. Anthropic's advice for several models names a starting level and then allows certain moves away from it only after evals, meaning tests of output quality on your own tasks, support the move.

Some of these conditions guard the way up. Claude Opus 4.7 begins coding and agentic work at `xhigh`, and `max` is justified only if evals show measurable headroom left at `xhigh`. Claude Haiku 5.5 has a similar gate on both `xhigh` and `max`: use them where evals show better quality, and check at the same time how Claude Sonnet 5.6 compares on performance, cost and speed. Those two levels also reject `thinking: {"type": "disabled"}` on Claude Haiku 5.5 with a 400 error, so the eval requests must omit `thinking` or send `thinking: {"type": "adaptive"}`.

Other conditions guard the way down. Claude Opus 4.8 shares the Claude Opus 4.7 guidance, with `xhigh` for coding and agents and `high` for most other intelligence-sensitive workloads, and it drops to `medium` or `low` only after you have measured that quality holds there. Claude Fable 5.1 starts at its `high` default and moves to `medium` or `low` for routine or latency-sensitive work once evals confirm the quality.

Where the condition is the kind of workload, the advice reads differently. Claude Opus 4.7 keeps `high` as its minimum for most intelligence-sensitive jobs and uses `medium` for cost-sensitive ones. Claude Fable 5 starts at its `high` default, steps down to `medium` or `low` for routine work and rises to `xhigh` for the most capability-sensitive workloads, where Claude Fable 5.1 may use `xhigh` or `max`.